The Orshot connector exposes named tools to Claude, each prefixed with `orshot_`. Among those listed for rendering, templates and workflows are the following:

```
orshot_batch_render
orshot_batch_render_template
orshot_create_template_design
orshot_duplicate_template
orshot_create_template_folder
orshot_create_workflow
orshot_create_dynamic_url
orshot_configure_embed
```

Two of these names refer to batch rendering and three to templates and template folders. The remaining three refer to creating a workflow, creating a dynamic URL and configuring an embed.